Counting tokens means submitting a prompt's content to Claude Platform ahead of the real request, which raises the question of how that content is handled. For retention, the answer is that the token counting feature, at `/v1/messages/count_tokens`, qualifies for zero data retention, abbreviated ZDR. The qualification is not unconditional, because the group of models called Covered Models is subject to restrictions.